`sk-ant-admin01-` is the prefix on the secret of a Console Admin API key, the credential a program uses to manage a Claude Console organization. Spotting those characters at the start of a secret identifies it as this type of key. The Claude Console displays the complete value only once, when the key is created, so copy it at that moment and save it in a secrets manager.